An organization deciding how to adopt Claude's security capabilities can choose according to the way it already operates, Anthropic said. It might rely on a services team to guide the rollout, or use a trusted security platform that has the capabilities embedded. The remaining option of the three is direct use of Anthropic's own scanning product, Claude Security.